**No synced skills on Bedrock, a gateway, or a restricted start**

A developer running Claude Code in the terminal through Amazon Bedrock, or another third-party provider, won't receive the skills enabled on claude.ai. A Claude apps gateway session doesn't receive them either. This holds regardless of whether `CLAUDE_CODE_SYNC_SKILLS` is set. How the session is launched or configured can rule out the sync just as firmly: it is skipped in bare mode, in a session started with `--safe-mode`, and in one that sets `CLAUDE_CODE_DISABLE_NONESSENTIAL_TRAFFIC`.